Existing processes probably track artifacts already, though not in Markdown: Jira for work items, a requirements tool, Figma for designs, a change board for approvals. Since auditors and regulators accept these systems, replacing them is difficult, and a Markdown-first workflow with Claude has to fit around them. Claude Academy's AI-native SDLC playbook resolves this artifact by artifact, leaving copies or links everywhere except in one system, which is named the source of truth.